An impatient new postdoc wants to be at the bench by Monday and sees weeks of deliberating over a topic as lost time. The Intuition Pumps skill in Anthropic's bio-research plugin argues the reverse. Its key message is that spending extra time on problem choice is the highest-leverage activity in science: "A well-chosen problem executed reasonably well will have more impact than a mediocre problem executed brilliantly." The skill tells Claude to begin, when the user is ready, with the Phase 1 questions. These initial discovery questions are allotted 5-10 minutes and cover his research area, what excites him about science, his existing strengths, his current constraints, and his 1-5 ratings of his current idea's likelihood of success and potential impact.